A school library's Go helper has Claude place holds on books, with a librarian's rules refusing some of them. The developer worries about an unattended evening run in which refusals and fresh requests go back and forth with nothing to end them.

The setting for this is `MaxIterations` in the Go SDK's beta tool runner (`BetaToolRunner`), which automates the tool use loop on the Claude API. Keeping it set bounds the loop.

It matters alongside denials because of how they work in Go. The runner always runs the requested tools, so a refusal is made inside the handler: an approval check, safe for parallel calls, returns an error before the hold is placed. That error is sent to Claude as a `tool_result` with `is_error: true`. The check keeps a single hold from happening, while `MaxIterations` limits the loop as a whole.